Over a weekend, the process that launches workers for a game studio's Claude Code cloud sessions crashed. Nobody noticed until Monday, when Kenji found a pile of sessions that had never begun.

The studio uses a Claude Code self-hosted environment, in public beta on Team and Enterprise plans, with on-demand runners. The crashed process was the orchestrator, which starts runners as sessions queue. While it is down, no on-demand runner starts and sessions wait. The critical Prometheus alert `ClaudeOrchestratorAbsent`, for on-demand runners only, fires when no orchestrator in the namespace has been scraped for 5 minutes:

```yaml
groups:
  - name: claude-code-self-hosted-on-demand-orchestrator
    rules:
      - alert: ClaudeOrchestratorAbsent
        expr: absent(claude_code_self_hosted_orchestrator_connected{namespace="claude-runners"})
        for: 5m
        labels: {severity: critical}
```

Kenji replaces `claude-runners` with his orchestrator's namespace. When the alert fires, he checks the orchestrator workload first, and its scrape target next if the workload is running.